A support-ticket classifier needs only a one-word label, so its developer set a very small output limit. After the switch to Claude Sonnet 5.6, some tickets come back with no label at all.

Thinking explains the gap. On Claude Sonnet 5.6, thinking is billed as output and counts toward `max_tokens`, so it can use up the limit before any text is written. The Messages API response then ends with `stop_reason: "max_tokens"`.

The code should inspect the stop reason before trusting the output. In the Python SDK:

```python
response = client.messages.create(
    model="claude-sonnet-5-6",
    max_tokens=2048,
    output_config={"effort": "low"},
    messages=[{"role": "user", "content": "..."}],
)

if response.stop_reason == "max_tokens":
    print("Stopped at the limit; text may be missing")
```

The limit also needs more room. For a classifier that previously ran without thinking, the recommendation at `low` effort is to raise `max_tokens` by about 1,024.